Analysts using a database query helper choose between quick and thorough work with a slider, sometimes before typing anything and sometimes right after an answer arrives. The developer, building on the Messages API with Claude Opus 5.6, queues each change until the analyst's next question, assuming a `role: "system"` entry must always follow a `user` turn.

That queue is unnecessary. The strict placement rules cover mid-conversation system messages that carry content. A `system` message with empty content that only sets the effort level renders nothing at its position, so its rules are looser. It can be the first entry in `messages`, and it can follow any turn, including an ordinary `assistant` reply.

One ordering limit remains: the effort-only message goes after everything already sent. The helper appends it at the end of the existing history and never slips it in between earlier turns.